Do tool inputs and JSON responses need separate schema rules on the Claude API? One set of JSON Schema limitations covers both. Standard JSON Schema is supported with some features missing, and a gap such as numerical constraints applies to a response schema as much as to a tool that has `strict: true`. The two share a grammar pipeline. Model version does matter, since Claude 5.5 and earlier models have some different rules and limits. The features in question are JSON outputs and strict tool use.